**Q: I copied a colleague's snippet for the Claude refusal-fallback middleware, but it came from an SDK in a different language. The option names should carry over, shouldn't they?**

Don't count on it. Client-side fallback, in which SDK middleware handles falling back after a refused Claude request, differs by language. For that reason the middleware's names and options are documented SDK by SDK rather than once for all of them. Open Anthropic's "Client-side fallback reference", find the SDK that your project uses, and take the names and options from there. The same page gives the middleware's retry rules and explains how it differs between languages, so compare those differences against what your colleague's snippet assumes.